**`quickdesign meta insights` and `quickdesign meta report`**

`quickdesign meta insights` is the QuickDesign CLI command for an account-level timeseries with a comparison against the previous period. It queries the live Meta API and takes 10–30 seconds. The time window is either a preset such as `last_30d` or a `--since`/`--until` date range. `quickdesign meta report` instead gives a per-creative report, which is cached and may lag reality.

```bash
quickdesign meta insights --account act_X --preset last_30d --human
quickdesign meta insights --account act_X --since 2026-05-01 --until 2026-05-31
quickdesign meta report --account act_X --preset last_30d --human
```